A web address fetched by code that Claude ran can surface in several places in the traces Claude for M365 sends to an OpenTelemetry collector you operate: inside the recorded code, inside the printed text, or on a separate tool span for the fetch. The first two belong to the code execution tool, whose input is the code and whose output is what it printed, both limited by the attribute size cap. A collector delivered by an administrator-managed settings document gets tool inputs only when that content category is selected, and tool outputs only when their category is selected and traces are on.